Token counts for a home renovation estimator climb whenever someone asks for the price of one type of tile. Search results bring along plenty of unrelated text, and all of it lands in the context window, the material that Claude reads to answer.

Dynamic filtering in the Claude API addresses this. Claude writes and executes code that filters search results before they reach the context window, which improves both accuracy and token efficiency. It is supported by `web_search_20260209`, `web_fetch_20260209` and later versions of those server-side tools, on Claude 4.6 and later models, Fable and Mythos included.

The estimator gets it by using one of those models and declaring a recent tool version:

```json
{ "type": "web_search_20260318", "name": "web_search" }
```

Filtering activates automatically. The previous version, `web_search_20250305`, comes without it.